Running enterprise automation recipes, managing the integrations that join business applications, monitoring how workflows perform, and creating complex data transformations are tasks that one plugin in the Claude marketplace says it supports. Its listing states that this work goes through an enterprise automation platform. Both the platform and the plugin carry the name Workato.